**Four mistaken beliefs about tools in the Claude API**

A tool is an operation that an application describes to Claude with a schema. Claude requests it, and the application's code or Anthropic's servers carry it out. Newcomers misjudge tools in both directions.

*"Defining a tool costs nothing, so add one whenever possible."* Each call that Claude makes to a tool means at least one more round trip. When the task is lightweight and the reply trivial, the waiting can outweigh the work being done, and the tool is better left out.

*"A serious application routes every capability through a tool."* A `translate_text` or `summarize_article` tool adds a detour to something Claude does from training alone. Translation, summarization and general-knowledge questions are answered directly from a plain request.

*"A question-answering endpoint should at least have tools available."* Consider a single question, a single answer and no side effects, such as a reader asking what a sonnet is. No operation exists to be run, which leaves a tool with no job.

*"Claude said it updated the record, or could have, so no tool is needed."* This error runs the other way. The model never runs anything on its own. It can write out an email, describe a file, or explain how a record should change, but sending, writing and updating happen only when a tool performs them. Fetching has the same boundary. Today's weather, a current price and the rows in a company database lie outside the training data or are specific to one system, and Claude reaches them only through a tool.